**Recognizing a browser tool call in the beta Messages API**

A call to `read_network`, `read_page`, `right_click` or `screenshot` in the Claude Platform's beta Messages API can be recognized by its fields. The `toolset_name` is `"browser"`, the `name` is the tool's own name, and the `type` is `"tool_use"`. Arguments sit in an `input` object, while the `id` is a string limited to letters, digits, underscores and hyphens by the pattern `^[a-zA-Z0-9_-]+$`. Types with this shape include `BetaBrowserReadPageToolUseBlock` and `BetaBrowserScreenshotToolUseBlock`.

```json
{ "type": "tool_use", "id": "call_7", "input": {}, "name": "screenshot", "toolset_name": "browser" }
```